**Auditing an application before moving to Claude 4.6**

Two questions tell a developer whether a Claude API request needs rewriting. Does it go to a Claude 4.6 or later model, or to Claude Mythos Preview? And does its last assistant turn hold partial text for Claude to finish? Only when both answers are yes does the request return a 400 error. Requests to earlier models are fine, and so are assistant messages located elsewhere in the conversation. The unsupported pattern is last-turn prefill, which better instruction following and intelligence have made unnecessary for most of its former uses.